# Design note: a growing tool catalog with a stable prompt cache

**Problem.** An assistant built on the Claude API has a large tool catalog, and each conversation uses only a few of the tools. The design should let new tools appear mid-conversation without losing prompt cache hits.

**Rejected option: rewriting `tools` each turn.** The prompt cache is a prefix in the order `tools` → `system` → `messages`, and a change invalidates its own level plus all later ones. Modified tool definitions would wipe out all three caches. A second risk applies on Claude models with preserved thinking: editing the tools invalidates the thinking blocks that follow the edit, and a request that returns those blocks can get a 400 error. The way to avoid that error is to change tools or instructions by appending a message.

**Chosen option: `defer_loading` with tool search.** A small group of tools is always loaded and cached. The rest are deferred, which means that they are left out of the system-prompt prefix. Tool search lets Claude discover a deferred tool when it needs one, and the definition then enters the conversation history inline as a `tool_reference` block. Nothing in the prefix changes, so every turn keeps the same cache hit.

**Interaction with strict mode.** Some of the tools use strict mode, for which the API constructs a grammar. On Claude 5.5 and earlier models, deferral has no effect on that construction. The grammar is built from the complete tool list, deferred tools included, so grammar caching also survives when tools load dynamically.